**My admin handed me an Inference hooks secret that begins with `whsec_`. New to this. How do I turn it into the key for the HMAC?**

Remove the prefix, then base64-decode the rest. For Inference hooks, available only to Claude Enterprise organizations, the signing secret is the value after `whsec_`, encoded with the standard base64 alphabet, the one that includes `+` and `/`. The signature in the `webhook-signature` header uses that same alphabet. In Python:

```python
import base64

key = base64.b64decode(secret.removeprefix("whsec_"), validate=True)
```

Avoid a URL-safe decoder. It derives the wrong key bytes whenever the secret contains `+` or `/`, which is most of the time, and the signatures your AI security server computes from that key won't match Anthropic's.